A Claude Code plugin hook meant for the plugin's own MCP tools will never fire if its matcher holds only the server name, such as `db`. The matcher has to spell out the complete tool name, which combines the plugin, the server, and the tool. For a `query` tool on server `db` in `my-plugin`, write `mcp__plugin_my-plugin_db__query`. The general pattern is `mcp__plugin_<plugin>_<server>__<tool>`.